**What to fill in before initializing the Zoom Video SDK for Linux**

Initialization of the Zoom Video SDK on Linux needs the domain `"https://zoom.us"`, which goes in the required `domain` field. A developer who wants logs sets `enableLog` and can name the log files through `logFilePrefix`. Indirect access to raw data is switched with `enableIndirectRawdata`. A speaker test file path sits one level deeper: `speakerTestFilePath` is a member of `ZoomVideoSDKExtendParams`, reached through the `extendParams` pointer. The struct that gathers these settings is `ZoomVideoSDKInitParams`.

```cpp
struct ZoomVideoSDKExtendParams {
    const zchar_t* speakerTestFilePath;
    // Additional extended parameters
};
```